The multiagent approaches in Claude Managed Agents (beta) number three. Delegating to subagents means the agent assigns tasks to other agents and reads their reports. Writing a dynamic workflow means the agent produces a program that runs many agents in the background and combines their results. Consulting an advisor model means the agent asks for guidance and carries on with the work itself. Only the first two hand work to other agents. Advisor models aren't available on Amazon Bedrock.